`MessageCountTokensParams`, imported from `com.anthropic.models.messages`, describes a token counting request in the Claude Java SDK. Its builder takes a model ID, such as `claude-opus-5-6`, and the message to measure. The built object is passed to `client.messages().countTokens(...)`, and calling `.inputTokens()` on the result yields the count of input tokens as a `long`.

```java
import com.anthropic.models.messages.MessageCountTokensParams;

long tokens = client.messages().countTokens(
    MessageCountTokensParams.builder()
        .model("claude-opus-5-6")
        .addUserMessage("Hello")
        .build()
).inputTokens();
```